Dmitri maintains a C library and has deny rules for Read and Edit in his Claude Code permissions. After an update, Claude's attempt to time a build was refused outright, with no question put to him:

```bash
time -p make build
```

The cause was a change in Claude Code 2.1.268 that checked Read and Edit deny rules against Bash lines the permission checker can't analyze, such as those using `eval` or `env -C`. Claude Code 2.1.273, released September 15, 2026, reverted that change. In 2.1.273, commands like `time -p make build` prompted for permission again instead of being denied. Dmitri could run `claude --version` to see whether he had the release with the revert.